The ap-processor skill in Anthropic's small-business plugin gives a specific treatment for a credit memo, a credit issued by a vendor. Its coding rules say to record it as a negative bill against the same vendor. They add a warning for Claude: "Never net it silently into an unrelated invoice." Credit memos appear in the skill's table of categories that routinely go wrong.